Prompt caching in the Claude API works as a prefix match. The prefix is the leading part of a prompt, and caching depends on that part staying identical byte for byte between requests. Any byte change, anywhere in the prefix, invalidates everything after it. An edit near the start of the prefix therefore invalidates more cached content than an edit near the end, since more content follows it.